A deployment that takes longer than expected can leave an administrator with no token exchange to show when the Claude Console stops listening. Nothing has to be rebuilt: the issuer, the service account and the federation rule remain, and the rule's detail page offers the test again. Passing it requires the workload to complete a successful exchange within the 15 minutes that follow creation of those resources. This check is the connection test that ends the Connect workload wizard for Workload Identity Federation on the Claude API.